**Q: Since Delivery Hero built its own agent, Herogen, I take it they have no use for Claude Code?**

They use both, for different kinds of work. Herogen, Delivery Hero's autonomous software delivery agent, is designed to complete tasks on existing code on its own. Claude Code supports engineers in more exploratory work: building new projects from scratch, experimenting with design approaches, and developing features that benefit from back-and-forth between the developer and the model. In the Claude case study on Delivery Hero, Rodrigue Schäfer, the company's Vice President of Platform, described that relationship as one of "symbiosis between the engineer and the agent."